**SQL behind Agent SDK transcript storage in Postgres**

Writing a batch of transcript entries takes one `INSERT` statement with multiple rows. Reading them back takes `SELECT entry ... ORDER BY id`, which sorts by the `BIGSERIAL` column of the `claude_session_entries` table. In the Claude Agent SDK for TypeScript, these two statements are what the reference adapter `PostgresSessionStore` runs: the insert is its `append()` method and the select is its `load()` method. The class is an example that is not published to npm.